**How many test cases do I need for my first eval of a Claude app?**

Aim for somewhere between fifteen and a hundred inputs. An eval here means a set of input examples, a way to run your Claude-powered application against each one, and a way to grade each output. The lower bound keeps the score from swinging on one flaky case, and the upper bound keeps the set small enough that a person will really read it before approving it. You don't have to get the final size right on day one, because the set can always grow later. The one caveat is hill-climbing, meaning repeated rounds of changes aimed at raising the score. If you already plan to do that, size the set against the improvement you hope to detect as well.